Tool descriptions in a photo-studio booking agent get edited weekly. Some deploys leave open conversations working, and others trigger 400 errors. The team wants to predict which.

On Claude models with preserved thinking, a prefix check verifies that the system prompt, tools, and earlier messages behind a thinking block haven't changed. A tool marked `defer_loading: true` sits outside both that check and Claude's context until a message or a tool search result refers to it.

Before that first reference, the team can add, update, or remove the deferred tool without it counting as a change. After the reference, the same edit is a change and can invalidate later thinking. That explains the mixed results: each conversation depends on whether it has referred to the edited tool.

Turning `defer_loading` on or off also counts as changing `tools`, so the flag should stay fixed within a running conversation.